**`anthropic.APIError` handling around entity resolution**

`anthropic.APIError` is the Anthropic Python SDK exception that the Claude Cookbook knowledge graph guide catches around each per-type call to `resolve()`, its function that asks `claude-sonnet-5-5` to cluster names. On failure, every name of that type becomes its own `Cluster`, a Pydantic model with `canonical` and `aliases` fields. The clusters then populate two dicts: `alias_to_canonical` (alias to canonical name) and `canonical_info` (type and aliases per canonical name). Here `etype` is the current entity type and `entities_of_type` holds its raw entities.

```python
try:
    clusters = resolve(etype, entities_of_type)
except anthropic.APIError as e:
    clusters = [
        Cluster(canonical=n, aliases=[n]) for n in {x["name"] for x in entities_of_type}
    ]
for cluster in clusters:
    canonical_info[cluster.canonical] = {"type": etype, "aliases": cluster.aliases}
    for alias in cluster.aliases:
        alias_to_canonical[alias] = cluster.canonical
```